# Funding a request that an app bills to someone else

When a product sends a Claude API request on a customer's behalf, one organization's account has to cover the cost. Linked billing, a beta feature of Claude Platform OAuth on the Claude API, lets that account be the customer's. The customer links their Claude organization to the product's OAuth app, and the app marks the requests that the customer pays for.

**The billed organization pays.** If your app bills a customer, the money comes from the customer's organization. If another company's app bills you, it comes from yours.

**It must pay Anthropic directly.** A customer is billable only when its Claude organization covers API usage through prepaid credits or invoiced billing. That rules out organizations billed through a cloud marketplace (AWS, Google Cloud, or Azure), and organizations that hold only a Claude subscription with no Claude API access of their own.

**The kind of credit matters.**

| Funding on the billed organization's account | Pays for these requests |
| --- | --- |
| Credit bought in the Claude Console | Yes |
| Invoiced billing | Yes, the organization is invoiced |
| Monthly API credits from Claude Max, Ultra, and Team plans | No |
| Credits from Anthropic's partner, VC, and startup programs | No |

The plan credits are among the Anthropic promotional credits that can't pay for this usage.

**An account with nothing usable can be refused.** The Claude API can answer with a 402, covered under the error `linked_organization_spend_limit_reached`. The response doesn't reveal whether missing credit or a spend limit was the cause, so an app can't tell the customer which one it was from the response alone. The app's own organization is never billed in the customer's place.